**Which Claude Science skill? Questions and answers**

Skills in Anthropic's Claude Science app are pre-built Python code that, if enabled, lets Claude query open scientific databases.

*I have an m/z value to look up.* `metabolomics-workbench-database` runs m/z lookups, and it also searches RefMet nomenclature and 4,200+ public Metabolomics Workbench studies. For a known human metabolite, `hmdb-database` covers 220K+ of them in the Human Metabolome Database, with NMR/MS spectra, pathway membership, biomarker associations and properties.

*Where do I get an EEG dataset?* From OpenNeuro, through `openneuro-database`, which finds and pulls EEG, MEG, PET, MRI or fMRI datasets in BIDS format. Neuron reconstructions and morphometrics come from NeuroMorpho.Org through `neuromorpho-database`, by species, brain region or cell type.

*I want a fast BLAST.* `gget` is meant for one-liner lookups of that kind, along with gene info, enrichment and reference genome downloads. Its 20+ databases include NCBI, Ensembl, UniProt, ARCHS4, Enrichr, OpenTargets, PDB, AlphaFold and BLAST.

*I need to map IDs across many providers.* `bioservices` handles ID mapping and pathway analysis through one interface to 40+ services, among them KEGG, Reactome, QuickGO, BioMart, Ensembl, UniProt, ChEMBL and PubChem.

*My data sits behind NCBI E-utilities.* If no more specific skill covers it, use `biopython` (Bio.Entrez). It spans all NCBI Entrez databases: PubMed, Gene, Nucleotide, Protein, SRA, Taxonomy, Assembly and BioProject.

*How do I look for distant homologs?* `hmmer` serves remote homology and domain identification, running phmmer, hmmscan, hmmsearch or jackhmmer against Pfam, UniProtKB and Reference Proteomes. For structural homologs that the sequence would miss, `foldseek` searches CATH, ESMAtlas, PDB100 and AlphaFold DB by 3D structure.